`product` names the product surface that produced a row's usage in the legacy Claude Enterprise report `GET /v1/organizations/analytics/user_usage_report` (scope `read:analytics`). It is null unless `product` is in `group_by[]`, and it can also be null when usage cannot be attributed to a known surface. Values include `chat`, `claude_code`, `cowork`, `office_agent`, `claude_in_chrome`, `claude_design`, `claude-tag` (Claude Tag, the Claude product in Slack), `chat_cowork_unified`, `claude_meetings`, `science` and `cc_security_autopatch`, which is work that Claude Security runs for the organization. Some unattributed usage is reported as "other".

```bash
curl -G https://api.anthropic.com/v1/organizations/analytics/user_usage_report \
    -H "Authorization: Bearer $ANTHROPIC_API_KEY" \
    -d 'starting_at=2026-09-01T00:00:00Z' \
    -d 'group_by[]=product'
```